The preserved-thinking migration workflow is interactive by design. It finds and fixes the edits that invalidate replayed `thinking` blocks on Claude API models such as Claude Mythos 5.2, and it depends on three things: a capture of real request bodies, a test slice, and live replays against the API. Each needs the involvement or approval of the person who owns the harness, meaning the code that builds the requests. That applies to every live replay.